Contacting your Anthropic account team is the way to ask for access when you want to run a Claude Managed Agents server yourself. The offering to ask about is self-hosted Claude Managed Agents, in which the server provides an API and, at the same address, a browser console for creating agents and running sessions.